**Q: One of my colleagues deleted a Claude project last week and now wants it back. If our Primary Owner runs an organization export today, will the project be in there?**

No, an export started today won't contain it. On Claude Team and Enterprise plans, messages, files, and projects that have been deleted from the account are left out of any data export initiated after the deletion.

How the content was removed makes no difference. The rule covers items that individual users deleted manually, like your colleague's project, and items removed through enterprise retention settings. If the organization wants content to show up in an export, the Primary Owner needs to initiate that export before the content is deleted.